Two things edit the same agent at a media company: a nightly deployment script, and an engineer who sometimes adjusts the prompt by hand. The team lead worries that one will wipe out the other's change without anyone noticing.

Claude Managed Agents has a guard for this in its update call. When the engineer calls `client.beta.agents.update` in the Python SDK, he passes the agent's current `version`, which confirms that he is updating from a known state. If another process updated the agent concurrently, his update is rejected instead of silently overwriting the other change.

```python
retrieved = client.beta.agents.retrieve(agent.id)

updated = client.beta.agents.update(
    agent.id,
    version=retrieved.version,
    system="You draft short headlines for news stories.",
)
```

In this code `client` is an `Anthropic()` instance and `agent.id` identifies the shared agent. The deployment script should pass `version` in the same way. An update that succeeds produces a new version of the agent.